Seismic recordings at a geology consultancy fill several disk arrays, and the analysis scripts query a database on the office network. Copying all of it elsewhere for each agent job is impractical, so the developer wants the agent's commands to run next to the data.

A self-hosted sandbox in Claude Managed Agents suits this. With `config.type: "self_hosted"`, bash commands, file operations and code execute inside the consultancy's own container, so filesystem contents and the sandbox's network egress stay in its environment.

Some things still travel. Whatever a tool takes as input or returns as output goes to Anthropic's control plane, because the model needs to see results: if the agent prints part of a recording, that text is sent. The `web_search` and `web_fetch` tools run on Anthropic's servers. The agent's skills and the contents of attached memory stores are stored by Anthropic as well.